**A colleague says Claude Opus 4.1, Opus 4, Sonnet 4 and Sonnet 4.5 are gone everywhere. Is that true?**

Not quite. All four are retired, but each has a cloud platform exception, and the exceptions differ. Claude Opus 4.1 is retired except on Claude Models on Google Cloud (Google managed) and Bedrock. Claude Opus 4 and Claude Sonnet 4 are both retired except on Claude Models on Google Cloud (Google managed). Claude Sonnet 4.5 is retired except on Amazon Bedrock (bedrock-runtime). So Claude Opus 4.1 has two platform exceptions, and each of the other three models has one.